Resolving a merge conflict by keeping both sides seemed harmless to a developer at an escape-room booking service. The settings file of their self-hosted Claude Managed Agents server now has one `mail` section from the main branch and another `mail` section from a teammate's branch. The server log contains `a key is written twice`.

That message means that two sections in the settings file share a name. The fix is to merge them into one. If the first `mail` section supplies `mail.host` and `mail.port`, and the second supplies `mail.username`, the developer gathers all three under a single `mail` section and deletes the leftover one. As with any settings error on a self-hosted Managed Agents server, a restart comes after the edit.